**Decision guide: which Zoom Video SDK Windows names go with which feature**

This guide matches features to the accessor on `IZoomVideoSDK`, the main C++ interface, and to the related structs listed in the Zoom plugin's Windows Video SDK API reference.

**If the app live streams,** the accessor is `getLiveStreamHelper()`. The struct `ZoomVideoSDKLiveStreamParams` holds three `const zchar_t*` strings: the RTMP URL in `streamUrl`, the stream key in `streamKey`, and the broadcast URL in `broadcastUrl`. Incoming streams have a separate accessor, `getIncomingLiveStreamHelper()`.

**If the app works with phone users,** start from `getPhoneHelper()`. The struct `InvitePhoneUserInfo` keeps the country code apart from the number:

```cpp
struct InvitePhoneUserInfo {
    const zchar_t* countryCode;
    const zchar_t* phoneNumber;
    const zchar_t* displayName;
};
```

**If the app shares a screen,** call `getShareHelper()`. Share options live in `ZoomVideoSDKShareOption`, which has two booleans, `isWithDeviceAudio` and `isOptimizeForSharedVideo`. Cursor information is carried by `ZoomVideoSDKShareCursorData`, which includes `int x` and `int y`.

**If a view's dimensions need to be described,** `ZoomVideoSDKViewSize` stores them as the integers `width` and `height`.

**For the remaining features,** the accessor name identifies the area:

| Feature | Accessor |
|---|---|
| Live transcription | `getLiveTranscriptionHelper()` |
| CRC | `getCRCHelper()` |
| Whiteboard | `getWhiteboardHelper()` |
| Subsessions | `getSubSessionHelper()` |
| Real-time media streams | `getRealTimeMediaStreamsHelper()` |

When declaring a variable for the final row, use the type `IZoomVideoSDKRTMSHelper*`, which is what that accessor returns.